Agent Skills accept two kinds of credentials: those for the Claude API, or those for a cloud platform that offers Skills. The feature, which extends Claude with folders of instructions, scripts, and resources, is stable on the Claude API, Claude Platform on AWS, Claude Models on Google Cloud (Anthropic managed), and Microsoft Foundry. Foundry carries two limits: only Hosted on Anthropic deployments qualify, and the skill version download endpoint is not supported there.